Carried-forward blocks make up most of the input when a new `user` turn follows a tool use cycle on a Claude API model that strips previous thinking blocks, such as Claude Haiku 4.5. The tools configuration, earlier user messages, text responses, tool use blocks and tool results all move into the new turn and keep counting toward the context window. The thinking block Claude generates in the current `assistant` turn counts as well. Only the previous thinking block is dropped.